**The automatic cache breakpoint is free on top of my four manual ones, isn't it? (Claude API)**

It isn't. A Claude API request has 4 cache breakpoint slots in total, and automatic caching, which you enable with the top-level `cache_control` field, occupies one of them. If explicit `cache_control` markers on content blocks have already taken all 4, adding the top-level field makes the request fail with a 400 error.

The arithmetic leaves you with a choice: up to 3 explicit markers alongside automatic caching, or 4 explicit markers with no top-level field. In a multi-turn conversation, the marker on the most recent turn is the natural one to remove, because the automatic breakpoint does that same job.